Nine car dealerships share one Claude-based service-booking assistant, and each dealership is a child organization under the group's parent organization. The group's developer wants to check that no dealership's record of access events was rewritten, and she has started emailing nine managers to collect nine API keys.

She needs only one. The transparency log, a beta part of Access Transparency on Claude Platform for eligible customers, is an append-only, signed record of Access Transparency events, read through the Compliance API. A parent-organization key reads the log of any enrolled child organization when the request passes the `organization_id` parameter naming that child.

The shared key does not merge the work: each dealership still gets a separate verification with its own state. A dealership's log endpoints return `404` until its first Access Transparency event is recorded after enablement. Endpoints and response shapes can change during the beta.